A member may keep an older plugin version even though a newer one has synced from Git, because the update can be held until its content scan is done. This applies to member-owned plugins and was announced on January 7, 2027, with a gradual rollout across organizations. If your integration equates "newest" with "served", or hunts for failed updates in a plugin's scan result, revise that Plugins API code.